**Q:** IntelliJ can't resolve `AnthropicOkHttpClient`. I tried `com.anthropic.models` since everything else seems to be there. What am I missing?

**A:** The client classes are kept apart from the `models` packages. In the Claude API Java SDK there are two client types to know, `AnthropicClient` and `AnthropicOkHttpClient`, and they come from the prefixes `com.anthropic.client` and `com.anthropic.client.okhttp`:

```java
import com.anthropic.client.AnthropicClient;
import com.anthropic.client.okhttp.AnthropicOkHttpClient;
```

The packages under `com.anthropic.models` contain other things. For example, `com.anthropic.models.messages` has the non-beta request and response types, and `com.anthropic.models.beta` has the beta-flag constants. Once you have a client, `client.messages()` is the path to the non-beta endpoint and `client.beta().messages()` is the path to the beta one.